**What `f` does with command rows in Claude Code's `/usage`**

The `f` fix shortcut (Claude Code v2.1.305 or later) treats two kinds of command row in the `/usage` recommendations differently:

```text
40%  Switch from max to high effort · /effort high
30%  Compact before you step away · run /compact
```

The first row ends in an `/effort` command with no `run` before it, so Claude Code runs that command. The second ends in `run` and a command, so pressing `f` does nothing for it, and you enter `/compact` yourself at the Claude Code prompt. Recommendations appear on Pro, Max, Ultra, Team, and Enterprise plans.